Give a coding agent one job in Claude Managed Agents (beta), and an instance of that agent runs in an environment, does the job and produces outputs. Messages pass between your application and the agent along the way: a user's turn, the result from a tool, a report on status. Those messages are known as events, and the running instance performing the task is called a session.